Someone who needs their terminal session to change things in every part of a Claude Console organization can't rely on a regular `ant` CLI login, since that is confined to one workspace. They must meet two prerequisites for broader access: running the newest release of the Claude Platform `ant` CLI, and having the organization's admin role. A person who satisfies both can request the scope that turns the login into an organization-wide admin sign-in, `org:admin`.